What has the company already written about its checkout service? Dele, a technical writer, suspects the answer is spread over three Atlassian tools. He needs a short digest of it, and afterwards a new wiki page and a ticket for the gaps he finds.

Both halves of that job match key capabilities of the Atlassian MCP plugin for Claude Code. The first capability is searching and summarizing content across Jira, Compass and Confluence, which reaches all three places where Dele's material may sit. The second is creating issues and pages via natural language, meaning that he describes the ticket or page in a sentence. He connects his Atlassian Cloud account, asks in plain words for a search and summary on the checkout service, and then asks for the issue and the page.